A wedding-planning app sends one job to several cooperating agents: one shortlists venues, one compares caterers, and one drafts the schedule. The developer keeps a spreadsheet that gives each helper its own allowance and is looking for the setting that enforces those slices.

Claude Managed Agents (beta) has no such setting. A multiagent session gets one session budget, a hard spend ceiling priced at public list rates, and all of the session's threads draw on it together. Per-thread caps don't exist. Each thread's consumption is priced at whichever model served that thread, and consultations with an advisor come out of the same total at the advisor model's rates.

The developer should add up the allowances and set that sum when creating the session. In Python, for $9:

```python
session = client.beta.sessions.create(
    agent=agent.id,
    environment_id=environment.id,
    budget={
        "type": "limit",
        "max_list_cost": {"amount": "900", "currency": "USD"},
    },
)
```

The amount is in US cents.